**`x-should-retry: false` after a server fault**

If a Claude API request fails from an unexpected fault within Anthropic's own systems and the response sets `x-should-retry` to `false`, do not resend it. When such failures keep recurring, give support the request ID, found in the error body's `request_id` field. This class of failure is HTTP 500 with the type `api_error`; a 500 typed `timeout_error` belongs to the timeout case instead.